**Code review: a scheduled certificate renewal job for an MCP tunnel**

A teammate running MCP tunnels on Claude Platform (research preview) with Docker Compose proposed this nightly command for renewing the tunnel's server certificate:

```bash
docker compose run --rm setup renew-cert \
  --api-url="$API_URL" \
  --output=dir:/path
```

**Comment 1: drop `--api-url`.** That flag belongs to `setup init`. The `setup renew-cert` subcommand signs a new server certificate with the stored certificate authority (CA) and never contacts the API. Its flags are `--output`, `--cert-duration` and `--renew-before`.

**Comment 2: this renews every night.** `--renew-before` tells the command to skip its work when the current certificate has more than the given duration left. The default is `0`, meaning always renew, so the job as written issues a new certificate on each run. With `--renew-before=720h` the command does nothing while more than 30 days of validity remain, which makes it safe on a fixed schedule.

**Comment 3: keep `--output`.** The job does not run in a Kubernetes pod, so the auto-detected default `k8s-secret:mcp-tunnel` is unavailable and the flag is required. A `dir:/path` value is one of the two accepted forms; `k8s-secret:NAME` is the other.

**Comment 4: omitting `--cert-duration` is fine.** New certificates get the default validity of `2160h`, which is 90 days.

The revised command:

```bash
docker compose run --rm setup renew-cert \
  --output=dir:/path \
  --renew-before=720h
```